By default, a Claude Desktop SSH remote session, in which Claude Code runs on the remote host, keeps going when that host can't start the sandbox that the organization's policy asks for. The user sees a warning, and shell commands can run unsandboxed. An administrator who wants those sessions stopped sets the Claude Desktop configuration key `sshHostSandboxUnavailable` to `refuse`. The value `warn` gives the same behavior as leaving the key unset.